Code that parses an HTTP 200 reply from `GET /v1/organizations/claude_tag/slack_workspaces`, the Claude API's beta List Slack Workspaces method for Claude Tag, finds seven members on every workspace: the identifier `id`, the timestamps `created_at` and `updated_at`, the `settings` object, the `sources` object, Slack's own identifier at `slack.workspace_id`, and `type` with the value `"slack_workspace"`. These workspace objects are the elements of the `data` array, which sits in the JSON body beside the `next_page` cursor.